**Diagnosing a failed Claude Code cloud session**

Three GitHub-side obstacles to a Claude Code cloud session (SAML single sign-on, an IP allow list and a suspended app installation) once produced only a generic hint about installing. Starting with 2.1.273 on September 15, 2026, the message identified the actual cause. A separate failure was clarified too: if session creation was blocked by an expired or revoked Claude login, the error directed the user to `/login`.